To show users a brief label of what Claude is currently working on during a streamed Messages API response, set the thinking display to `"titles"`; a single `thinking_delta` event holds no more than one such title. To show just the progress notes written between tool calls, which only some models produce, choose `"updates"`. Both of these thinking display values are in beta.